**Worked example: comparing ST042 and ST043 with Claude and Benchling**

A researcher has Claude connected to Benchling, a research data platform, and wants to know how two preclinical studies relate. The opening message states which studies matter and what to find out:

```
Summarize the study designs for ST042 and ST043 and how they're different, including a table indicating key differences. Link all my notebook entries and sources.
```

Claude fetches the study data through Benchling's agents and condenses it into one comprehensive summary that draws attention to the main differences.

The reply opens with an overview of each study, listing study ID, duration, animal model and principal investigator. ST042 (ID bfi_ZWJIMRJbt) used 14 Apoe−/− mice and ran from February 12, 2024 to March 6, 2025. ST043 (ID bfi_1cQtyNuu) used 12 C57BL/6 wild-type mice and ran from January 8, 2024 to March 7, 2025. Cecilia Cheng led both.

A key differences table follows, and then a written explanation. Dosing is one contrast: 0.5-1.0 mg/kg in ST042 against 0.75-1.5 mg/kg in ST043. Tissue collection is another, with 64 samples in ST042 and 14 in ST043.

Next come the shared elements, among them the LNP003-L006 formulation, the analytical methods (HPLC, ELISA, histology) and a three-group design of control, low dose and high dose. A list of key notebook entries names EXP25000831, EXP25000829 and EXP24000468 for ST042 and EXP24000469 for ST043. A conclusion closes the summary.

For detail that the summary omits, the researcher follows the Benchling notebook URLs that Claude supplies, which look like `benchling.com/entry/bfi_ZWJIMRJbt`. They lead to the original protocols, attachments, results and visualizations.